**Q: I've been reading through the Claude Tag Slack channel data source in Anthropic's Terraform provider. Am I right that the parent channel level calls its attribute `slack_channel_id` too, even though it points at the parent?**

Yes, that's correct. In `anthropic_beta_claude_tag_slack_channel`, the `sources` block records the settings level behind each setting, and `slack_parent_channel` is one such level. It holds a single read-only string named `slack_channel_id`. The value is the parent channel's identifier, and it starts with `slch_`.

The shape is identical under `sources.environment_id`, `sources.guest_policy` and `sources.instructions`. The neighbouring `slack_channel` level has an attribute of the same name and prefix, so the enclosing level is what tells you whether the identifier refers to the channel itself or to its parent. The provider is public beta software, and breaking changes may require configuration updates.